**We've carefully tuned Claude Code Review per repository: a few on Manual, most on every push, two switched off. If I now set Review runs on the GitHub organization's row, my per-repo choices are kept, right?**

Mostly not. Setting **Review runs** on the organization's row applies the option you select to every repository in that GitHub organization, and that includes the ones you configured individually. It happens each time you set the row, so a later change overwrites individual choices again. The exception is your two switched-off repositories: any repository turned off on its own row remains off. You can set a repository differently afterward by clicking **Edit** on its row in **Organization settings > Claude Ship** on claude.ai.